To see spending week by week, track what's coming due, or keep chosen figures together in one place, a user can ask Claude for a chart, a calendar, or a dashboard. What Claude builds isn't fixed, because the user can go on adjusting it afterward. Anthropic described these options when it announced Personal Finance in Claude on November 5, 2026.